**Does connecting Ashby to Claude keep each person limited to what they're already allowed to do in Ashby? I assume it authenticates per user.**

Yes, according to Ashby's listing in the Claude marketplace. It says Ashby connects Claude to your live recruiting data "through secure user-level OAuth", meaning the authorization is granted at the level of the individual user. The listing goes on: "Every request and action respects your existing permissions and your data stays protected." That wording covers both lookups and changes, so reading a candidate profile and moving an application's stage are each subject to the permissions of the user who connected. These statements are the listing's own description of the plugin's security.